**Q: What does Netomi mean by "turn-based" versus "stream-based" AI?**

The distinction comes from Justin Wexler, President of Netomi: "Turn-based AI is task-oriented. Stream-based AI is scene-aware." Turn-based AI, such as a chatbot, waits for a question and tries to complete a task. His example is a traveler who spends twenty minutes comparing flights, connections and seats, opens a chatbot, and is asked "How can I help?" as though none of that browsing happened. Wexler sees a digital experience as a scene that keeps changing, with many signals and decisions at once. Netomi's stream-based agentic system follows that experience as it unfolds and adapts it in real time.